`config/mcp-proxy.yaml` holds the allowed upstream ranges for the proxy of an MCP tunnel on Claude Platform (research preview). They are written as a YAML list of CIDRs under `allowed_ips`, nested inside `upstream`:

```yaml
upstream:
  allowed_ips:
    - 10.0.0.0/8
    - 172.16.0.0/12
    - 192.168.0.0/16
    - 127.0.0.0/8       # loopback, for local testing only
```

The first three entries are the RFC1918 private ranges. The fourth is loopback and is meant only for local testing.